On a busy match day, a producer at a sports-scores app rewrote Claude's instructions for the newsroom Slack channel by hand. Two days later an engineer ran `terraform apply` for an unrelated change, and the producer's wording was gone.

This is how Anthropic's Terraform provider treats Claude Tag settings (the Claude Tag API is in beta, for Claude Enterprise organizations only). A resource declares the complete settings of one Slack channel or workspace, so the next apply undoes most changes made outside Terraform.

For the new wording to last, it has to go into `instructions` inside `settings` on the `anthropic_beta_claude_tag_slack_channel` resource, followed by `terraform apply`. If the team would rather block such edits up front, Claude Tag read-only mode stops most manual edits before they happen. If the newsroom should own the settings, a `removed` block with `destroy = false` ends Terraform's management and keeps the channel.